Hana has just taken over a wedding venue's bookings from a coworker who left. One large enquiry sits open in GoHighLevel, and she has no idea what was said to the couple or what should happen now.

For a single deal like this, the Sales Pipeline for GoHighLevel plugin, made by MakeBox for Claude, has the `plan-next-step` skill. It reads everything about one GoHighLevel deal and says the next step to take, with a message or task ready. Three kinds of request call for it: what to do with a deal, how to move it forward, or a deal summary. Hana's situation fits all three. She could ask Claude to summarize the couple's deal and tell her how to move it forward, and the skill would supply a next step together with a prepared message or task.